A normal exit is what a Claude Code self-hosted runner starts once it releases its last session, for example after `--release-idle-session-min` frees the only idle session it held. Since the runner process ends, your supervisor should restart it, and the restart should use a fresh filesystem instead of reusing the previous one. Runners execute cloud sessions inside your network as part of self-hosted environments, a public beta on Team and Enterprise plans.